**International data transfers for consumer Claude users**

International data transfers can occur because Anthropic is a global company and may process data in different countries where it or its partners operate. This applies to consumer products such as Claude Free, Pro and Max, and to Claude Code used from those accounts. When data is transferred outside the European Economic Area (EEA) or the UK, Anthropic ensures protection through two mechanisms: adequacy decisions and Standard Contractual Clauses (SCCs).